**`The gateway's TLS certificate changed during sign-in`**

`The gateway's TLS certificate changed during sign-in: it no longer matches the one you trusted` stops Claude Code's `/login` to a Claude apps gateway. A sign-in request reached a server whose certificate doesn't match the one the developer accepted when `/login` started. Three situations cause it: replicas behind one address serving different certificates, TLS interception on the path, or a certificate rotation while the sign-in was in progress. To fix it, serve one certificate for the hostname, then have the developer start the sign-in again and review the new certificate at the trust prompt.